**Status text after tool results, but no reasoning anywhere**

Logs from a Claude API tool loop show no reasoning ahead of the first call and none after results, yet progress updates with text arrive once tool results are returned. That combination identifies the `"between_tools"` thinking type. If the same logs showed no thinking of any kind at either point, the pattern would instead match the `"disabled"` type. Neither of these two types reasons before the first tool call or after a tool result.